A link might open in Chrome after Claude clicks it in an email app, although the user never approved Chrome for Claude. The safeguards can hide the Chrome window from Claude; they cannot block the link from opening. This shows a limit of per-app permissions in computer use, where what Claude does in one application can spill into another. Pro, Max, and Ultra plans have this beta feature in Claude Cowork and Claude Code, within Claude Desktop on macOS and Windows.